**Q: I juggle a lot of Claude Code conversations and can never find the one I want again. Can I label them somehow?**

You can name them. Claude Code 2.0.64, released December 10, 2025, added named sessions. Run `/rename` to give a session a name. To return to it from inside the REPL (the interactive Claude Code prompt), use:

```
/resume <name>
```

From the terminal, use:

```bash
claude --resume <name>
```

That release also improved the `/resume` screen. It grouped forked sessions together and added two keyboard shortcuts: P to preview and R to rename.